Drifting into auto-building, or needing to reset the collaborative frame, are the two triggers for one particular skill in the TouchDesigner plugin listed in the Claude plugin marketplace. Loading it sets a collaborative mode, in which Claude is told to act as a thinking partner in TouchDesigner rather than as a builder. The skill that sets this mode is called `td-colab`.